An online shop runs an agent on a Claude Haiku model to clean up product catalogs in many small steps. It is cheap and quick, but on messy supplier data the owner wants smarter decisions. Moving the whole agent to a larger model looks too expensive.

A middle path on Claude Platform is the advisor tool, currently in beta with the header `advisor-tool-2026-03-01`. Haiku remains the executor, the model that generates most of the tokens, and an Opus or Fable model is added as the advisor that it consults for strategy. The shop should expect to pay more than with Haiku alone, but less than it would by switching the executor to a larger model.

Supported Haiku models are `claude-haiku-5-5` and `claude-haiku-4-5-20251001`. The developer adds a tool of type `advisor_20260301` to `tools` in the Messages API request, naming an advisor that forms a valid pair with the executor.